"Which beta flag do I turn on?" asks a new hire on a team that builds a home-brewing supply store's product advisor in Go. She has to upload equipment manuals once so that Claude can be asked about them in many conversations, and a teammate remembers that file uploads once needed a special header.

No flag is needed. The Files API, the Claude API feature for uploading a file and referring to it by ID, is out of beta. Go code calls it through `client.Files` and sends no beta header, so `files-api-2025-04-14` stays out of new code.

```go
meta, err := client.Files.Upload(ctx, anthropic.FileUploadParams{
    File: anthropic.File(f, "upload_me.txt", "text/plain"),
})
```

Here `f` is an opened file. The one thing to check is the dependency: this form requires Claude API Go SDK 1.65.0 or later.